A contributor named Ola has written schemas and several worked examples for one of the Model Context Protocol (MCP) extensions in a shared repository. She is about to push them all into the folder that holds the extension's specification, thinking that they have no other permitted home.

SEP-3392 (Extension Lifecycle, created 2026-09-25) leaves her more room. The specification itself MUST be at `specification/<stage>/<name>` in the `ext-<area>` repository, where the stage is `experimental`, `beta` or `stable`. Schemas, SDK packages, examples and other supporting files MAY live elsewhere in the repository. One recommendation comes with that freedom: supporting files that belong to one extension SHOULD say which. This matters in Ola's case because one repository can group related extensions at different stages. She can keep her files outside the stage directories and name the extension that they serve.